# Design note: what the TypeScript MCP authorization example depends on

The TypeScript example server for Model Context Protocol (MCP) authorization, protocol version 2026-07-28, rests on three assumptions that a team adopting it should record.

**Package versions affect behavior.** The install commands are:

```bash
npm install @modelcontextprotocol/server@^2.3.0 @modelcontextprotocol/express@^2.0.2 \
  @modelcontextprotocol/node express jose zod@4
npm install --save-dev tsx @types/express
```

The `^2.0.2` range matters because the `expectedResource` option of the `requireBearerAuth` middleware requires `@modelcontextprotocol/express` 2.0.2, and older versions disregard it. The project also sets `"type": "module"` in `package.json`, keeps its code in `server.ts`, and starts with `npx tsx server.ts`.

**The authorization server must be reachable at startup.** The server fetches the authorization server's metadata when it launches and exits if it cannot connect, as the Python example does too. The TypeScript code additionally throws when the metadata request fails or when the document's `issuer` is not equal to the configured `ISSUER`.

**The middleware relies on what the verifier reports.** After validating a JWT, `verifyAccessToken(token)` builds an `AuthInfo` object from the token's claims, held in `payload`:

```typescript
return {
  token,
  clientId: String(payload.client_id ?? payload.azp ?? ""),
  scopes: typeof payload.scope === "string" ? payload.scope.split(" ") : [],
  expiresAt: payload.exp,
  // jwtVerify has checked that the token's audience is this server
  resource: MCP_SERVER_URL,
  extra: { sub: payload.sub },
};
```

Four values come from claims: the client ID from `client_id` or else `azp`, the scopes from the space-separated `scope`, the expiry from `exp`, and the subject from `sub`. The `resource` field is the MCP server's URL. `expectedResource` refuses the token when this reported resource is different or missing, but it doesn't read the token. The `audience` option of `jose`'s `jwtVerify` must therefore stay in place.